The `actor` fields on a Compliance API `Activity` record, together with its timestamp, serve as join keys for a SIEM (security information and event management system). An `Activity` record is one event from the Activity Feed. The five keys are:

- `actor.user_id`
- `actor.email_address`
- `actor.ip_address`
- `actor.user_agent`
- `created_at`

Four of them describe the actor behind the event, and the fifth gives its time.